`io.modelcontextprotocol/ui` is the namespace of the MCP Apps extension, the official Model Context Protocol (MCP) extension for interactive user interfaces. The extension specification is kept in the `specification` folder of the `modelcontextprotocol/ext-apps` repository on GitHub, at https://github.com/modelcontextprotocol/ext-apps/tree/main/specification. Work on that specification, and on the SEPs (MCP proposals) related to it, is in scope for the MCP Apps Working Group.